Claude Platform on AWS has its own setup procedure for Enterprise Frontier Safeguards (EFS, beta), and that procedure is where customers on the platform start. The general customer-owned storage steps still apply to them, but for the bucket itself, the one in your own cloud account that holds a workspace's Sealed Safety Data. Claude Models on Google Cloud (Anthropic managed) has a separate EFS setup procedure, and customers on that platform begin with it instead.